Limited networking is what the environments created in a set of Managed Agents examples use as of Claude Code 2.1.286; those examples belong to the `claude-api` skill. A browser link also disappeared in that release, having been taken out of the output of these two commands:

```
/ultrareview
claude ultrareview
```